A model provider's response about usage doesn't describe the individual Claude Desktop user, while the app presents the limits under **Settings > Usage** as that user's own. For this reason, an LLM gateway must keep one request out of what it passes on to providers: Claude Desktop's `GET /api/oauth/usage`. The reply comes from the gateway, either status `200` with the user's limits or status `404` when no limits should appear.